**We'd like the agent's code to run inside our own VPC. I've heard Claude Managed Agents allows that, but is it true?**

It is. By default, Claude Managed Agents lets you delegate both orchestration and tool execution to Anthropic-managed cloud containers. Anthropic also offers self-hosted sandboxes for teams that want control over tool execution, so the agent's code, filesystem, and network egress never leave their environment.

This option exists because the architecture decouples the brain from the hands. The brain is the harness that calls Claude, and the hands are the sandbox where code executes. Since the two run separately, the hands can live anywhere, including inside your Virtual Private Cloud (VPC).